**Could someone paste a full `agents.create` call with an MCP server in it? I learn better from whole examples.**

This TypeScript call defines a Claude Managed Agents agent with the built-in toolset plus one MCP server:

```typescript
const agent = await client.beta.agents.create({
  name: "MCP Agent",
  model: "claude-opus-5-6",
  mcp_servers: [
    { type: "url", name: "my-tools", url: "https://my-mcp-server.example.com/sse" },
  ],
  tools: [
    {
      type: "agent_toolset_20260401",
      default_config: { enabled: true, permission_policy: { type: "auto" } },
      configs: [
        { name: "web_fetch", enabled: false },
        { name: "web_search", enabled: false },
      ],
    },
    { type: "mcp_toolset", mcp_server_name: "my-tools" },
  ],
});
```

Auth is deliberately absent: credentials go in a vault that the session attaches through `vault_ids`. Enable the web tools only when the job needs the web. Under the `auto` permission policy, a call can pause for your approval; answer `deny` when nobody is watching the run. Run this during setup, not in the request path.